**Q: I unzipped cli_project.zip expecting a chatbot that can already read and edit documents. Is that built in from the start?**

Not yet. The starter version of the chatbot in the Claude Academy course "Claude with Google Cloud's Vertex AI", `cli_project.zip`, already includes basic chat functionality with Claude, so you can ask it something like "what's 1+1?" as soon as setup is done. The MCP (Model Context Protocol) server capabilities and the document management features get added on top of it in the course videos that follow, and those additions turn it into a fully functional document-aware chatbot. The finished version, `cli_project_COMPLETE.zip`, is available for checking your work.